# Worked Example: Bringing an Experiment to the MCP Progressive Disclosure Working Group

A developer maintains a Model Context Protocol (MCP) server with a very long tool list and has experimented with tool-search, one of the organization strategies that the Progressive Disclosure Working Group (WG) considers alongside grouping and code-mode. She wants the group to look at her results. Three questions come up, and each has a defined answer.

**Where do findings get discussed?** The weekly discussion meeting fits, because experimental findings are one of its three purposes. The other two are approach review and requirements alignment. She asks how long the call runs and learns that the duration has not yet been determined.

**Who controls the calendar and the queue?** The meeting time is awkward for her, and she hopes her proposal will be taken up ahead of another one. Both matters go to the WG Leads, who handle scheduling and meeting logistics autonomously and who likewise prioritize proposals within the group autonomously. Neither request needs group consensus or a Core Maintainer.

**Who settles the design?** During review, participants disagree about how the experimental extension should be structured. This is a technical design question inside the group's scope, so the authority shifts: WG consensus decides it. The Leads' autonomy over schedule and priority does not extend to the design.

If her work ends up as an experimental extension in the group's repository, it SHOULD support at least Python and TypeScript implementations, with end-to-end working demonstrations and detailed integration instructions.